**HIPAA and the Microsoft 365 connectors for Claude Desktop**

*For an organization that follows HIPAA, which Microsoft 365 connector fits Claude Desktop on third-party inference? And once HIPAA readiness is enabled, is PHI fine everywhere?*

Use the local connector, which is built into the desktop app. The Anthropic-hosted Microsoft 365 server, known as the remote connector, has not been evaluated for HIPAA compliance.

On your second question, no. Anthropic's BAA doesn't cover Claude Desktop on Claude Platform on AWS or on Claude Models on Google Cloud (Anthropic managed), and enabling HIPAA readiness doesn't change that. Sessions that use either of those providers must stay free of PHI. What Claude reads through the local connector still enters the conversation, which goes to your inference provider.